A programmer who mostly writes Python has made a few edits to the Go code of the Anthropic Terraform provider. His indentation and spacing follow his own habits, and he wants to tidy the files to match the project before asking anyone to look at them.

The provider's code style is the standard gofmt code formatter. The repository anthropics/terraform-provider-anthropic includes a script that applies it:

```sh
$ scripts/format
```

This matters for his contribution because the project's pull request steps tell contributors to make their changes following the code style guidelines, and gofmt is what those guidelines name. He runs the script after editing and then continues toward his pull request.